**My company is on an Enterprise plan and I find Memory under Settings > Capabilities. Can I pull in what another AI assistant knows about me?**

Not at the moment. Seeing Memory in Settings > Capabilities means you're on Claude's legacy memory experience. The other sign is a setting named "Generate memory from chat history" in the updated Settings layout. Legacy users can generally bring memory over from other AI providers through Claude's built-in import flow on the web and Claude Desktop, but Enterprise plans are the exception: memory imports aren't currently available for Enterprise on the legacy experience. A legacy user on Free, Pro, Max, Ultra or Team can import. If you saw Settings > Memory or "Generate memory from chats," you'd be on the new memory experience, where Enterprise imports are available.